# Worked Example: Laying Out a Jira MCP Server

Suppose a team maintains a Node/TypeScript MCP (Model Context Protocol) server for Jira that already depends on v1 of `@modelcontextprotocol/sdk`, and it wants the project to match the Node/TypeScript guide in Anthropic's mcp-builder skill.

**Choosing the name.** The required pattern is `{service}-mcp-server`, lowercase and hyphenated, so the project becomes `jira-mcp-server`, which is one of the guide's own examples alongside `github-mcp-server` and `stripe-mcp-server`. A name such as `jira-mcp-server-v1` would break the rule against version numbers and dates. One built around a single feature would break the rule that names stay general. The chosen name also meets the other two criteria: it describes the integrated service and is easy to infer from the task description.

**Filling the root.** Three files sit at the top of `jira-mcp-server/`: `package.json`, `tsconfig.json` and `README.md`. Two folders join them. `src/` contains the TypeScript code, and `dist/` contains the built JavaScript files, with `dist/index.js` as the entry point.

**Sorting code inside `src/`.** Each piece has an assigned place:

| Code | Location |
|---|---|
| Main entry point, where `McpServer` is initialized | `index.ts` |
| TypeScript type definitions and interfaces | `types.ts` |
| Tool implementations, one file per domain | `tools/` |
| The Jira API client and shared utilities | `services/` |
| Zod validation schemas | `schemas/` |
| Shared constants such as `API_URL` and `CHARACTER_LIMIT` | `constants.ts` |

The project thus has two entry points with different roles: `src/index.ts` is the one developers write, and `dist/index.js` is the entry point among the built files.